# Briefing: reading type shapes in the Claude Managed Agents beta Agents API

Types in the beta Agents API of Claude Managed Agents come in several shapes. Four examples show what client code should expect.

The web fetch URL source tool filter, `BetaManagedAgentsWebFetchURLSourceToolFilterParams`, is flexible on input and fixed on output. It sets which tools' results contribute URLs that may be fetched. A caller may send the string "all" or "none", or an object whose `type` is "all", "none", "only" or "except". Responses use the object form, so these two values are alternatives only on the way in:

```json
"none"
```

```json
{"type": "none"}
```

Predefined agents for workflow runs, meaning the saved agents that a run's plan can use, have a resolved shape. The `BetaManagedAgentsMultiagentWorkflowsEnabled` object holds them in `predefined_agents` as `BetaManagedAgentsAgentReference` objects, each tied to a specific version. Every reference has three fields: `type`, which is `"agent"`, then `id`, a string, and `version`, an int32 number.

Skills are a choice between two types. A `BetaManagedAgentsSkillParams` value names a skill to load in the session container, and it is either `BetaManagedAgentsAnthropicSkillParams`, for an Anthropic skill, or `BetaManagedAgentsCustomSkillParams`, for a custom one.

User location is a single object type with no alternative variants at its top level. `BetaManagedAgentsUserLocation` carries an approximate location of the user, and its purpose is to localize search results.